`pia-generation`, the Privacy Impact Assessment skill in the privacy-legal plugin of anthropics/claude-for-legal, gives Claude three instructions that apply when matter workspaces are enabled. Claude is to load the active matter's `matter.md` for matter-specific context and overrides. Outputs go to the matter folder:

```
~/.claude/plugins/config/claude-for-legal/privacy-legal/matters/<matter-slug>/
```

Another matter's files must never be read unless `Cross-matter context` is `on`.